A data analyst is asked which of the company's many employee-written automations deserve more investment. The authors all insist theirs is essential, and he wants numbers instead of opinions.

Brainlabs, the media agency whose staff wrote roughly 400 skills for Claude Cowork in four weeks, looks at usage. Anthropic's case study says the team is using the analytics API to see which skills are actually getting used inside chains of thought, meaning Claude's reasoning as it works through a task. The stated purpose is for the library to grow on the basis of evidence rather than enthusiasm. That concern had a history at Brainlabs: CTO Ben Vincent said earlier versions of the library became unwieldy from over-enthusiastic agent creation. Usage data gives an analyst a record of which skills Claude actually draws on.